`--type` on `ant beta:sessions:events list` names one event type for the `ant` CLI to list from a Claude Managed Agents session, and the flag can be repeated. Giving it once for `user.message` and once for `agent.message` returns the messages from both sides of the conversation.

```bash
ant beta:sessions:events list \
  --session-id session_01JZCh78XvmxJjiXVy3oSi7K \
  --type user.message \
  --type agent.message
```

In a terminal, this list opens in an interactive explorer unless you add `--format auto`.